Grace builds a weekly digest of Claude admin changes for her operations team. Most lines read neatly, such as "false to true", but the line for the notice displayed to the organization prints an unreadable object, and so does the Slack one.

Those two settings are maps. The Compliance API's `GET /v1/compliance/activities` endpoint returns `ClaudeOrganizationSettingsUpdated` activities, and in their `updates` array a change to the organization banner setting has `type` `"organization_banner_settings"`, while a change to the Claude in Slack setting has `type` `"claude_in_slack_settings"`. Their `current_value` and `previous_value` are optional and typed `map[unknown]` or null, so they are neither booleans nor strings. Because the value type inside the map is unknown, Grace's digest can print each map as formatted JSON or compare the two maps key by key.